The Voila API plugin is an entry in the Claude plugin marketplace. Its listing describes it as "a definitive integration guide for the Voila API by The Despatch Company." The Voila API is a REST API for shipping work such as creating shipments and tracking them, and the plugin is meant to give Claude the reference knowledge needed to help someone integrate with it.